A support tools engineer connects her Claude agent on Amazon Bedrock to several MCP servers, one for tickets and one for an internal catalog. She lists both servers but wires up tools for only the first, and the configuration is rejected.

She is using the `anthropic_beta_bedrock_agent` resource of the Anthropic Terraform provider, which manages a Claude Managed Agents agent. Its `mcp_servers` argument lists the MCP servers that the agent connects to. Every server in that list must be referenced by an `mcp_toolset` in the `tools` argument, and unreferenced servers are rejected. She can either add an `mcp_toolset` for the catalog server or remove that server from the list.

Two further limits apply as she adds more: the list holds at most 20 servers, and their names must be unique within the array.